The Plugins page in Claude is a single page that holds plugins, skills, and connectors together. Anthropic's Claude changelog announced it under the title "Plugins, skills, and connectors move to one Plugins page" and said that it replaced three separate tabs, which had been named Skills, Connectors, and Plugins. A user who once opened one of those three tabs now opens the one Plugins page.